**Q: We have a manager agent with broad access that hands tasks to smaller worker agents. Is there a known risk in how permissions get passed down?**

There is, and Anthropic's "Zero Trust for AI Agents" guide calls it unscoped privilege inheritance. It occurs when a high-privilege manager agent delegates tasks without applying least-privilege scoping, so its full access context passes to a worker agent that should have limited rights.

The guide places this within a broader mismatch. AI agents often operate with elevated privileges or service accounts, and traditional identity systems were designed for human users and struggle to accommodate them. That mismatch, the guide says, creates exploitable security gaps.